**What kinds of MCP servers can Claude Managed Agents reach? Ours is private.**

A private server works through MCP tunnels. Claude Managed Agents (beta) has two ways to connect to MCP servers: it reaches remote servers that expose an HTTP endpoint, and it reaches private servers by way of MCP tunnels.

So a remote server with an HTTP endpoint takes the first path, and your private one takes the tunnel. The servers themselves are declared on the agent through the MCP connector. Once connected, the agent's calls to a server's tools appear as `agent.mcp_tool_use` events, with results reported as `agent.mcp_tool_result`.